**`claudeAiImport`, `deploymentDisplayName`, and `deploymentDisplaySubtitle` delivery in Claude Desktop**

`claudeAiImport`, `deploymentDisplayName`, and `deploymentDisplaySubtitle` are Claude Desktop managed configuration keys whose delivery options widened in v1.25927.0 (2026-08-04). That release let all three accept values from MDM (plist or registry deployment) and from a local configuration file, as well as from a bootstrap server, which supplies configuration remotely.